The `trade-study-report` skill in the Claude for Manufacturing plugin states its limit directly: "This skill recommends; it does not decide." The decision memo it produces is a draft that an engineer reviews, signs and defends in the design review. Nothing in that memo commits the plant to a design choice, and the skill writes nothing back to any system of record.